`getUser`, the identity function of the Chat SDK × Claude Managed Agents quickstart, has to be replaced before the app is exposed beyond localhost, since the demo version treats everyone as the same `local` user. The quickstart's `skill.md` says to substitute a real session lookup such as NextAuth, Clerk or a session cookie. It also says to scope the session routes to the resolved user. One suggested way is to write the user ID into the session's `metadata` at create time, then filter on that value in `listSessions` and `ownedSession`.